**How can I check what Claude Code is remembering?**

I've got a personal file in `~/.claude/` and another at the repo root, and I'd like to see what's in play.

**Answer:** Run the `/memory` command:

```
/memory
```

It shows what memory Claude Code is using. Memory here means your `CLAUDE.md` files, the markdown instructions Claude merges from broad to specific: `~/.claude/CLAUDE.md` applies to every project on your machine, `<repo-root>/CLAUDE.md` applies to the project, and a `<subdir>/CLAUDE.md` is loaded on demand when Claude reads files in that subdirectory. The same command lets you edit a file directly, which is handy if you spot a stale or missing rule while looking.